The lead of a small team that ships a Rust service calling Claude is deciding how carefully to read each update of Anthropic's client library before upgrading. He wants to know what can shift without a major version bump.

The CLAUDE.md of anthropics/anthropic-sdk-rust says the `anthropic` crate follows SemVer (semantic versioning) as Cargo defines it. New fields, variants and methods are not breaking changes. Four kinds of things may change in a minor release:

- beta items;
- defaults;
- retry rules;
- the minimum Rust version.

When one of these changes, the changelog says so. If his service uses beta items, relies on default settings or retry behavior, or builds on an older Rust toolchain, the changelog of each minor release is where he learns of it.